`anthropic-user-profile-id` is the request header for end-customer attribution on four platforms: Claude Platform on AWS, Claude Models on Google Cloud (Anthropic managed), Claude Models on Google Cloud (Google managed), and Microsoft Foundry deployments hosted on Anthropic. Its value is a user profile ID:

```
anthropic-user-profile-id: uprof_011CZkZCu8hGbp5mYRQgUmz9
```

Microsoft Foundry adds a condition. The header works there only once the organization holding your Foundry resource is linked to the organization that creates your user profiles.